"Tumblr Posts Skills - Automations.app" is a plugin listed in the Claude marketplace on claude.com, where it can be added to Claude. Its listing describes the plugin as 14 practical Agent Skills for writing, formatting, tagging, planning and reviewing Tumblr content. That content covers posts, media, reblogs, community discussions and queue-ready editorial calendars. Each included skill carries its own name, such as tumblr-accessibility-review, tumblr-blog-post-brief or tumblr-editorial-calendar.